**Q: How can my Zoom Video SDK web app tell whether chat is currently allowed, and whether private messages are?**

Call `getPrivilege()` on the chat client. It returns a `ChatPrivilege` value, which you import from `@zoom/videosdk`. The chat guide in the Zoom plugin for Claude lists three values. `ChatPrivilege.All` allows chatting to everyone and privately. `ChatPrivilege.NoOne` means chat cannot be sent. `ChatPrivilege.EveryonePublicly` allows sending only to everyone, with no private messages.

```javascript
import { ChatPrivilege } from '@zoom/videosdk';

const privilege = chatClient.getPrivilege();

switch (privilege) {
  case ChatPrivilege.All:
    break;
  case ChatPrivilege.NoOne:
    break;
  case ChatPrivilege.EveryonePublicly:
    break;
}
```